**Our worker crashed midway through a multi-day migration that a Claude agent was running. Which feature would have let it keep its progress notes?**

Memory. With the memory pattern, Claude reads and writes files in a memory directory, so what it records there survives process restarts and is available in later sessions. Anthropic's Memory tool is client-side: Claude works with a `/memories` directory, and you implement the storage backend behind it. Neither context editing nor compaction would have covered this case. Context editing prunes stale tool results and thinking blocks, and compaction summarizes earlier context near the context window limit, but both operate inside a single session and offer no cross-session persistence. You can keep them running alongside memory.